# An annotated client configuration for the Anthropic TypeScript SDK on Node.js

One constructor call in `@anthropic-ai/sdk` can set the retry count and three separate time limits. The numbered comments below are explained underneath.

```typescript
import Anthropic from "@anthropic-ai/sdk";
import { Agent } from "undici"; // version 7

const client = new Anthropic({
  maxRetries: 0,                     // (1)
  timeout: 60 * 1000,                // (2)
  streamIdleTimeout: 15 * 60 * 1000, // (3)
  fetchOptions: { dispatcher: new Agent({ bodyTimeout: 15 * 60 * 1000 }) } // (4)
});
```

**(1) `maxRetries`.** Left out, the value is 2, which means one original attempt and up to two more. Zero disables retries. A single call can choose its own number in the second argument: `client.messages.create(params, { maxRetries: 5 })`.

**(2) `timeout`.** The unit is milliseconds, and the clock restarts for every attempt. The default is 10 minutes. When retries are enabled, an attempt that runs out of time is sent again, and `APIConnectionTimeoutError` appears only if the final attempt times out too. Any `timeout` value also switches off the SDK's long-request check, which otherwise refuses a non-streaming Messages request whose `max_tokens` exceeds 21,333. For a stream or a file download, `timeout` stops counting once the response headers arrive.

**(3) `streamIdleTimeout`.** This option covers a stream that is already running. By default, 5 minutes without data fails the stream. It takes milliseconds, or `null` for no limit, and works on the client or on a request.

**(4) `bodyTimeout`.** Node's `fetch` enforces a 5-minute limit of its own, independent of line (3). Passing an `undici` `Agent` as the `dispatcher` raises that limit, so both lines are needed to allow 15 minutes on Node.js.